**Python libraries for data, plots and math in code execution**

The Python environment of the Claude API code execution tool includes commonly used libraries without any setup. Data science is covered by pandas, numpy, scipy, scikit-learn and statsmodels. Visualization uses matplotlib and seaborn. Math and computing have sympy and mpmath. The utilities are tqdm, python-dateutil, pytz and joblib. Because the container lacks internet access, further packages can't be added at runtime.